**Cowork's default state**

Cowork is on by default for Claude Team and Enterprise organizations whose members see **Chat** and **Cowork** as separate options. One exception applies: in organizations that have enabled HIPAA, Cowork is off by default. In either case, an Owner or Primary Owner can change the state with **Enable for your organization** in **Organization settings > Cowork**.